A sales enablement specialist adapting a prospect briefing for her firm has to decide how much of the page goes to narrative and how much to numbers.

The formatting notes of the Sales/BD (business development) template in the S&P Global plugin's tear-sheet skill give a proportion. Company Overview and Strategic Priorities should together take about 40-50% of the page. The first explains the prospect's business in plain language and is called the most important section; the second covers what leadership is focused on right now.

The Financial Snapshot gets secondary prominence and should be visually compact, small and clean. It is a single table of at most three rows (revenue, gross margin and employees), because the template says a rep needs to know only how big the company is, whether it is growing and whether it is healthy.